ZDR, or zero data retention, on Amazon Bedrock has two paths, and the one you take depends on who the ZDR is for. If it is for your end customers, you follow the steps named "Set up ZDR for your end customers". If it is for your company's own use of Claude, you ask your Anthropic account team how to start. In either case, the link between the AWS account and your Anthropic organization starts from AWS.